Projects, memory, and uncommitted work in a chosen folder all survive the deletion of idle sessions in Claude Desktop on third-party clouds, according to Anthropic's November 3, 2026 notice. The losses differ by session type: a Code session takes its conversation with it, a Cowork task takes its uploads and outputs, and a chat takes its files. This deletion follows the December 17, 2026 end of the setting named Suspend session deletion, or `sessionRetentionHold`.